**Q: I heard the Taktile connector lets Claude reach the agent playground and check credentials, not just edit agents. Is that right?**

That is right. Among the `agents__` tools on the Taktile connector's Claude marketplace listing are two for the agent playground, `agents__invoke_agent_playground` and `agents__read_playground_session`. Two more concern credentials: `agents__list_credentials` and `agents__test_credential`. The same group also contains `agents__list_models`. These five sit alongside the tools for creating and updating Taktile Agents and their versions, such as `agents__create_agent` and `agents__update_agent_version`. All of them come with the connector that brings your Taktile workspace into Claude.